**Giving SessionEnd hooks more time in Claude Code**

*Q: My cleanup hook gets cut off when I quit Claude Code. Any way to give it longer?*

A: Set `CLAUDE_CODE_SESSIONEND_HOOKS_TIMEOUT_MS`. It overrides the time budget for SessionEnd hooks, and the value is in milliseconds. The same number also becomes the timeout for every hook that doesn't declare its own `timeout`.

```bash
export CLAUDE_CODE_SESSIONEND_HOOKS_TIMEOUT_MS="10000"
claude
```

That example allows 10 seconds. Keep in mind that quitting isn't the only trigger the budget covers. It applies when the session exits, when you run `/clear`, and when you switch sessions through the interactive `/resume` command. To apply it each time `claude` runs, put the variable under the `env` key of a `settings.json` file.